# Exercise: order the steps for a two-host Docker Compose MCP tunnel fix

**Problem.** A Claude Enterprise MCP tunnel runs on Docker Compose with a first host and one host added from it. The setup component issued the server certificate. Both hosts have a wrong `TUNNEL_ID`. The first host's `.env` is edited, its new connect token is stored, and an Owner has supplied a setup token for the correct tunnel. (A research preview tunnel would need release 3.0.0 or later.)

(a) What runs on the first host? (b) How is success recognized? (c) What happens on the added host? (d) What changes if there is no setup token, or if only the added host is wrong?

**Solution.**

(a) From the deployment directory, remove the stored domain with `sudo rm data/tunnel-domain`. Immediately run setup, pasting the token at the prompt, and afterward apply the change on this host.

```bash
(
  printf 'Setup token: '; read -rs API_TOKEN; echo
  export API_TOKEN
  docker compose run --rm -T -e API_TOKEN setup </dev/null
)
```

(b) The log's final message is `init completed successfully`. Setup writes its certificate authority (CA) and the proxy's server certificate into `data/`; a CA found there is kept.

(c) Its turn comes after the first host is updated. Correct its `.env`, store a connect token because the ID is new, and copy the new certificate to it, which applies the change.

(d) Lacking a setup token for the correct tunnel, the setup step is just `docker compose run --rm -T setup`. When the added host alone is wrong, part (a) is skipped entirely: fix that host's `.env`, store a connect token for a new ID, and copy the first host's certificate to that one host.